**Letting Claude use an internal tool from a Python request**

To have Claude call a tool on an internal Model Context Protocol (MCP) server, a Messages API request lists the server's tunnel URL and opts in to a beta. Only the `url` is specific to MCP tunnels (research preview on Claude Platform); the rest follows the format of the MCP connector, the feature the call goes through. The mandatory header may be `mcp-client-2025-11-20`, `mcp-client-2026-09-15` or `mcp-client-2026-11-21`.

```python
client = anthropic.Anthropic()

response = client.beta.messages.create(
    model="claude-opus-5-6",
    max_tokens=1000,
    messages=[{"role": "user", "content": "Search the internal docs for the release checklist."}],
    mcp_servers=[
        {
            "type": "url",
            "url": "https://docs.YOUR_TUNNEL_DOMAIN_HERE/mcp",
            "name": "docs",
        }
    ],
    tools=[{"type": "mcp_toolset", "mcp_server_name": "docs"}],
    betas=["mcp-client-2025-11-20"],
)
```